Suppose Claude should check for an open issue before filing one wherever a team's tools are attached in Slack. Those tools come from a Claude Tag Bundle (a named set of access), so the fix is to overwrite the Bundle's instructions. The new text must satisfy the rules for Bundle instructions, and the Enterprise Admin API key needs the `write:claude_tag` scope. In the beta, Claude Enterprise-only Claude Tag API, the Python call is `bundles.update`, which hands back the Bundle:

```python
client = anthropic.Anthropic()

updated = client.beta.organization.claude_tag.bundles.update(
    "capp_011CZkZjLP1cWxj5EtMmdgbq",
    instructions="Look for an open issue before you file one.",
)

print(updated.instructions)
```